JSON bodies of a Claude Messages API tool loop, meaning the requests and responses exchanged when Claude calls a tool, are worth reading field by field in two situations. One is calling the API with no SDK. The other is debugging what your code sends. A single tool call produces four bodies to inspect: the request that defines the tool and asks the question, the response with the call, the request that adds the result, and the response with the answer.